**The workspace travels in the URL, not in a header**

Where does a request made without an SDK state its workspace on Claude Models on Google Cloud (Anthropic managed)? It goes in the URL, whose form is given on the docs page for the platform. For credentials, the request presents a Google access token as `Authorization: Bearer <Google access token>`. Two headers stay out of it: `x-api-key`, and the one made unnecessary by the URL, `anthropic-workspace-id`.